**Q: "Workload Identity Federation" showed up while I was reading about Claude Platform OAuth. What's it doing there?**

It's a way for your back end to authenticate when it calls `auth.claude.com`, for example during the Linked billing code exchange. Your identity provider issues a token to your back end, and through Workload Identity Federation the back end presents that token to authenticate its requests. The provider can be any OpenID Connect issuer, and Anthropic offers guides for common identity providers. If you plan to offer Linked billing, having an identity provider that issues tokens to your back end is one of the requirements. Claude Platform OAuth is in beta, so endpoints, parameters, and behavior can change.